**Comparison: `reg-gap-analysis` and `policy-monitor`**

The Privacy Counsel Plugin (`privacy-legal`) in Anthropic's anthropics/claude-for-legal repository serves in-house privacy counsel. Regulation-to-policy gap analysis is one of its core workflows, alongside data processing agreement (DPA) review, data subject access request (DSAR) response drafting and privacy impact assessment (PIA) generation. Two of its commands deal with policy falling out of step, and they address different directions of change.

| | `/privacy-legal:reg-gap-analysis [regulation]` | `/privacy-legal:policy-monitor` |
|---|---|---|
| Kind of change | An incoming regulation | Internal practice drift |
| What it does | Diffs the new regulation against current policy and practice | Crawls outputs for drift between policy and practice |
| How it is used | Given a regulation to analyze | As a weekly sweep, or as a direct query about a proposed new practice |
| What it produces | A remediation plan | Draft updates to policy language |

The sweep in `policy-monitor` needs an outputs folder, which is set during setup; direct-query mode works without one.

The plugin as a whole is built around a practice profile learned from the team's actual privacy policy, DPA template and a reference PIA. The `cold-start-interview` skill writes the profile from its interview and those seed documents, saving it to `~/.claude/plugins/config/claude-for-legal/privacy-legal/CLAUDE.md`, where it survives plugin updates.

That profile is not static. `policy-monitor` is one way it improves, since the skill proposes updates when policy and practice diverge. Skills also report when an output fell back on a default worth tuning. A user can respond in three ways: by re-running setup, by editing the file directly, or by telling a skill to record a new position.